**Questions and answers for security teams: oversight in Claude for Government**

**What environment does the platform run in?**
Claude for Government delivers Claude's coding and agentic work capabilities through a FedRAMP High authorized environment. According to Anthropic, agencies receive capabilities comparable to what its commercial customers have, without compromising compliance requirements, and new capabilities generally follow the commercial release cadence.

**What do authorizing officials receive?**
Security teams and authorizing officials get audit logs, along with documentation that supports the agency's ATO (authorization to operate) process. These belong to a set of governance controls that Anthropic describes as purpose-built for public sector agencies. The same controls let administrators set configuration defaults and allocate and control spending across departments.

**What gets logged, and who can read it?**
Administrative actions are recorded in an audit log, which organization administrators can review.

**What check applies to Anthropic's own operations?**
Sensitive operations on Anthropic's side require two-person approval.

**What is in a usage export?**
Only metering data. Because of that, agencies can answer ATO and IG (inspector general) requests without moving sensitive material.

**Where is conversation history kept?**
It stays local, on the agency-managed device.

**Where is the configuration guidance?**
Anthropic's FedRAMP Secure Configuration Guide is available through Anthropic's trust center. An agency that does not yet have the platform can request access at claude.com/solutions/government.